The office manager at a small architecture studio, Henrik, runs mail through Gmail and keeps documents in Google Workspace. He wants to know how much of that setup the Operations plugin in Anthropic's knowledge-work-plugins repository covers from the start.

The answer differs for his two needs. For email, which the plugin's files mark with the placeholder `~~email`, the included servers are Gmail and Microsoft 365, and no other options are listed. For the office suite, marked `~~office suite`, the included server is Microsoft 365, and Google Workspace is listed as another option. A placeholder of this kind stands for whatever tool the user connects in the category. Henrik's mail is therefore matched by an included server, while his documents call for connecting an MCP server for Google Workspace. A studio on Microsoft 365 would find an included server in both categories.